**Decision guide: project or no project for an end customer on Amazon Bedrock**

A platform is a company that serves Claude to its own customers, called end customers, through Amazon Bedrock. Enterprise Frontier Safeguards (EFS) keeps retained prompts and responses in storage that the customer controls. One question settles most of the setup for a new end customer: will they use EFS?

| | Uses EFS | Doesn't use EFS |
| --- | --- | --- |
| User profile (identifies the end customer to Anthropic) | Yes, linked to the project | Yes, created without the attestation |
| Bedrock project in the platform's AWS account | One of their own | Not needed |
| IDs on each request | Project ID and `user_profile_id` | User profile ID only |
| Claude Platform counterpart | A workspace with EFS on | A workspace without EFS |

**If the answer is yes,** the end customer's project plays the part that an EFS-enabled workspace plays on Claude Platform. The project isolates that end customer, and each request to the `bedrock-runtime` endpoint names both the project and its linked profile. A missing or different profile produces a 400 error.

**If the answer is no,** skip the project but keep the profile. Leave the attestation off when creating it, then identify the end customer on requests by that profile's ID alone. On Claude Platform such traffic would belong in a workspace without EFS. On Amazon Bedrock, the same result comes from naming no project.

**A risk for the first group:** omitting the project is how non-EFS traffic is sent, and a request that names no project can be served without EFS and with no error. A dropped project ID on an EFS end customer's request can therefore go unnoticed.